Elena, a freelance developer, has a cloud session busy with a long build fix in Claude Code on the web. She types a follow-up while Claude is still working, sends it, and immediately sees that she named the wrong branch. Her usual fix is a second message that says to ignore the first.

A message waiting for Claude to read it is a queued message, and she can take it back. Claude Code 2.1.269 (September 11, 2026) added this to cloud sessions in Claude Code on the web. Elena has three ways to do it: remove the message from the queue, press Esc, or press Up. The text returns to the message box, where she corrects the branch name and sends it again.

Timing is the condition. Taking a message back works only before Claude reads it.